Fatima teaches a weekend automation class, and one student's Python agent fails with an error that unexpectedly lists installation steps. The student never told the program where any tool lives and wonders how it went looking at all.

The Python Claude Agent SDK needs the Claude Code CLI, a `claude` executable that it starts as a subprocess. When `cli_path` is not set in `ClaudeAgentOptions`, the SDK searches the `PATH` and common install locations by itself. If that search finds nothing, connecting fails with a `CLINotFoundError`, and the message carries install instructions for the platform the code is running on.

Since the student's laptop has no Claude Code at all, Fatima has them install it with the command for their platform. They then confirm that `claude --version` works in the environment where the script runs.